`match_subject_prefix` comes with a conditional fix. When a Workload Identity Federation exchange for the Claude API fails for this reason, start by reading `sub` in the JWT-SVID, the identity token that Idira Secure Workload Access issued. That claim is expected to hold the SPIFFE ID your federation rule matches. Update the rule's `subject_prefix` to match it if the value is the SPIFFE ID of your workload or of its spiffe-helper, the tool that keeps a current JWT-SVID in a file.